`claude --teleport` pulls a Claude Code cloud session into the local terminal, and it supports sessions on GitHub Enterprise Server (GHES) repositories for Team and Enterprise plans.

```bash
claude --teleport
```

Before it loads the session history, teleport verifies that the terminal is in a checkout of the same GHES repository that the cloud session uses, so change into that checkout before running the command.